Version v2.3.x of the Zoom Video SDK for Web, a JavaScript library for custom video applications in the browser, is the release line that the documentation of the video-sdk/web skill was based on. That skill belongs to the partner-built Zoom plugin for Claude in anthropics/knowledge-work-plugins, and it records the number under its "Document Version" heading.